The customer-escalation skill in Anthropic's customer-support plugin opens its list of best practices with "Always quantify impact." Its stated reason is that vague escalations get deprioritized. The same skill supplies dimensions for assessing impact: breadth, depth, duration, revenue, reputation and contractual obligations, with questions such as how many customers or users are affected and whether pending deals are affected.